A C# developer at a hotel-pricing company copies a teammate's Python snippet for ending a job without waiting, and the option's spelling doesn't translate. Their pricing agent uses Claude Managed Agents (beta) with self-hosted workers. The work stop call takes a force option, `force: true`, which marks the work item `stopped` at once instead of waiting for the worker to confirm. Each SDK writes it differently:

| Language | Force option |
| --- | --- |
| C# | `Force = true` |
| Python | `force=True` |
| Java, Rust | `.force(true)` |
| `ant` CLI | `--force` |
| Go | `BetaSelfHostedWorkStopRequest: anthropic.BetaSelfHostedWorkStopRequestParam{Force: anthropic.Bool(true)}` |

He uses `Force = true` with `client.Beta.Environments.Work.Stop()`. Go nests the flag inside a request struct, so a later Go port needs the longer form. In all of these languages, forcing doesn't end an in-flight tool call sooner, because the worker still detects the stop on its next heartbeat.